**In the Zoom plugin's macOS Video SDK join example, the token is fetched after SDK initialization, correct?**

No, the token comes first. The macOS Session Join Pattern, a Swift example in the `video-sdk` skill of the Zoom plugin in anthropics/knowledge-work-plugins, opens its `joinSession` function with this line:

```swift
let token = try await tokenService.fetchVideoToken(sessionName: sessionName, userName: userName)
```

Only after that awaited call returns does the function run `try videoSDK.initialize(with: initParams)`. The `fetchVideoToken` call on `tokenService` receives the same `sessionName` and `userName` that were passed into the function, and the resulting `token` is later handed to `videoSDK.joinSession` as its `token:` argument.